The `--worktree` flag in Claude Code gives a task its own git worktree, which is a separate checkout on its own branch. Anthropic's AI-native SDLC playbook (August 21, 2026) has each parallel task run this way and illustrates it with two commands, each typed in a different terminal:

```
claude --worktree feature-auth
```

```
claude --worktree fix-rate-limit
```

Because each session works in its own checkout, the sessions do not collide on files.